**`tool_use` block: start time in a strict stream**

The `tool_use` block of a strict tool call starts, in a streamed Claude API response, when the call's first input is ready. A strict tool is one whose definition has `strict: true`, so Claude's inputs follow its JSON Schema. The input itself can be delivered parameter by parameter or in full when the call ends, and the readiness of the first input is what opens the block.